**Whether web_search and web_fetch results contribute fetchable URLs**

Results from the web_search and web_fetch tools can contribute URLs that a Managed Agents agent's web_fetch tool may then fetch. If no setting was made, both tools' results are allowed and the attribute reads as null. In the Anthropic Terraform provider, currently a public beta, the `anthropic_beta_agent` data source reports this setting in the read-only attribute `server_tool_results`, part of `web_fetch.url_sources` under `tools.agent_toolset_20260401.configs`.

```
tools.agent_toolset_20260401.configs.web_fetch.url_sources.server_tool_results
```